**`axt-verify` suddenly exits with status `1` on all our new events, though older ones pass. They don't even have a `user_profile_id`. What could cause that?**

One cause to check is an outdated release. If your Access Transparency transparency log (beta) has started writing a leaf version (entry format) that your release cannot rebuild, every event with that version is reported as a verification failure with exit status `1`. This includes events without any of the version's optional fields, such as `user_profile_id` in `0x02`. Leaves of versions the release does rebuild keep verifying.

Run `axt-verify version`; `0x02` needs `v0.2.0` or later. Failures from this cause clear when a release that rebuilds the version runs on the same `--state` file, and the append-only check resumes where the last run ended.